**Tax Season Organizer: 2025 figures and other tax years**

The brackets, wage base and due dates in `reference/calculation-assumptions.md`, a file of the `tax-season-organizer` skill in Anthropic's small-business plugin, are 2025 figures. The skill tells Claude to name the tax year in every output. When preparing a year other than 2025, Claude is to say so loudly before showing any number, and then cite current figures from IRS.gov or ask the owner. The guardrail ends with a firm rule: "Never invent a bracket, a wage base, or a due date."